An online bookstore's Ruby backend has a stored support agent, and the developer needs to point a new conversation at it. In one place he has only the agent's ID, and in another he has the version number as well and wants to state it.

Claude Managed Agents accepts both. A session needs an existing agent, and in the Anthropic Ruby SDK the `agent` parameter of `client.beta.sessions.create` takes either a plain ID or a typed hash:

```ruby
# Plain ID
client.beta.sessions.create(
  agent: agent.id,
  environment_id: environment.id
)

# Typed hash
client.beta.sessions.create(
  agent: {type: "agent", id: agent.id, version: agent.version},
  environment_id: environment.id
)
```

The hash has three keys: `type` set to `"agent"`, `id`, and `version`. Versions exist because an update that changes an agent creates a new version, and the agent object is immutable per version. The typed hash is the form that lets him name one.